For a bedtime-story app, a product manager has drafted a dropdown that pairs every Claude Fable version with every routing option on Amazon Bedrock's `bedrock-runtime` endpoint, fifteen combinations in all. Anthropic's model table supports seven of them.

A routing option is the prefix of the inference profile ID, the string that names the model in a request. The listed pairs are:

- Claude Fable 5.2 (`anthropic.claude-fable-5-2`): `global`, `us`, `eu`
- Claude Fable 5.1 (`anthropic.claude-fable-5-1`): `global`, `us`
- Claude Fable 5 (`anthropic.claude-fable-5`): `global`, `us`

The `jp` and `au` entries come out of the dropdown entirely, and `eu` remains for one version, as `eu.anthropic.claude-fable-5-2`. Because AWS adds prefixes during a model's life, the developer should compare the dropdown with AWS's Anthropic model cards from time to time.